**Checking the Python SDK version before using newer Claude Managed Agents parameters**

Before seeding a session at creation, previewing a subagent's text on its thread stream or setting an agent's effort level from Python, check which SDK release is installed. In the Claude Managed Agents beta (`managed-agents-2026-04-01`), those tasks map to `initial_events` on `sessions.create`, `event_deltas` on thread streams and `model.effort`. The Anthropic Python SDK requirement for them is `anthropic>=0.118.0`.